When a conversation in Claude for Excel, PowerPoint, Word or Outlook approaches the context window limit, the add-in summarizes it automatically. A custom OpenTelemetry collector shows whether this followed an overlong request (`compaction.trigger` `reactive`) or came before one (`proactive`). It also shows the size change through `compaction.pre_tokens`, `compaction.post_tokens` and `compaction.tokens_saved`, the result through `compaction.success`, and the Office environment through `office.version` and `office.platform`. Claude for M365 records each summarization as a `CLIENT` span beneath `agent.query`, named `agent.compaction`.